Each time a customer uploads a floor plan, a home-renovation quoting site should set its Claude agent to work. The backend is a shell script. The developer has an agent ID and a cloud environment ID written down, and lacks only the request that puts them together.

In Claude Managed Agents (beta), that request creates a session. It is a `POST /v1/sessions` call whose body names the existing agent in `agent` and the environment in `environment_id`, and here also sets `async_tools` to `{"type": "enabled"}`:

```bash
curl -X POST https://api.anthropic.com/v1/sessions \
  -H "Content-Type: application/json" \
  -H "x-api-key: $ANTHROPIC_API_KEY" \
  -H "anthropic-version: 2026-10-21" \
  -H "anthropic-beta: managed-agents-2026-04-01" \
  -d '{
    "agent": { "type": "agent", "id": "agent_abc123", "version": 1 },
    "environment_id": "env_abc123",
    "async_tools": { "type": "enabled" }
  }'
# -> { "id": "sesn_abc123", ... }
```

The response returns a session ID such as `sesn_abc123`, which the script can store with the customer's quote. The agent must have been created first with `POST /v1/agents`.